Version `0.75.4` is the highest React Native release for which support is currently documented, and Expo currently has no support at all. Both limits apply to the Zoom Meeting SDK wrapper package `@zoom/meetingsdk-react-native`. They are reported by the Zoom plugin for Claude, a partner-built plugin in the anthropics/knowledge-work-plugins repository, whose Meeting SDK React Native setup guide tells developers to respect these documented support boundaries.